**Self-Test: Auditing Evals Built on the Claude API**

An eval scores a model, prompt or configuration on a set of cases. Try each question before reading its answer.

**1. Your cases have no `tags` field. How do you pick the sample for a close read?**
Draw twenty to fifty cases uniformly at random. Had `tags[0]` existed, you would stratify across it. Either way, the per-case checks are applied to this sample.

**2. The sample passed every checklist item. Is there any reason for the eval's owner to look at raw cases?**
Yes. A person reading even a handful of them notices problems that appear on no checklist.

**3. A per-case LLM auditor will review 1,500 cases. What does the work look like?**
Each case gets its own isolated model call with a tight audit prompt and returns a structured verdict; the verdicts are then aggregated. Expect a bill of roughly 1,500 cheap-model calls. Rename the fields in the audit prompt to match your eval's schema.

**4. Match each worry to its group of health checks.**
- "The cases may be wrong": task design.
- "The scaffolding may be wrong": harness design.
- "Cost and latency may be mismeasured": metrics hygiene.
- "The scoring may be wrong": grader design.
- "The signal may be too weak for this decision": can it detect the change you're after.

**5. You are writing an eval from scratch. Do the health checks apply only after it is finished?**
No. For a new eval, each item is a construction requirement that the runner, grader and case set should meet by default. For an eval that already exists, the same items form the verification pass run before anything is built on top of it.